A trivia game studio has an agent that pulls questions from the studio's own catalog. The developer's handler pops up an approval dialog for every lookup, including those already permitted, and testers are tired of clicking yes.

Claude Managed Agents (beta) marks each call so the dialog can be skipped. A call to a custom tool, one the client executes, arrives as an `agent.custom_tool_use` event with an `evaluated_permission` field. When the value is `"allow"`, the client runs the tool right away using `event.name` and `event.input`, then sends a `user.custom_tool_result` whose `custom_tool_use_id` is `event.id`. In TypeScript, with `callTool(name, input)` written by the developer:

```typescript
if (event.type === "agent.custom_tool_use" && event.evaluated_permission === "allow") {
  await client.beta.sessions.events.send(session.id, {
    events: [
      {
        type: "user.custom_tool_result",
        custom_tool_use_id: event.id,
        content: [{ type: "text", text: await callTool(event.name, event.input) }],
      },
    ],
  });
}
```

The approval prompt belongs to the `"ask"` value instead.